Ingrid inherited a deployment agent whose configuration checker rejects a shell tool entry. A colleague had renamed the tool "terminal" and added several extra keys, and she needs to know which shape is valid.

The entry is meant to be the bash tool definition `BetaToolBash20241022` of the beta Messages API (`POST /v1/messages`). Its `type` is `"bash_20241022"` and its `name` is `"bash"`, so "terminal" doesn't fit. The minimal form is:

```json
{"type": "bash_20241022", "name": "bash"}
```

Five fields are optional: `allowed_callers` (an array of fixed string values), `cache_control`, `defer_loading` (boolean), `input_examples` (an array of maps) and `strict` (boolean). Ingrid can restore the name and drop any key outside this list. A later bash definition, `BetaToolBash20250124`, is a separate object, so her checker should treat this field list as belonging to `bash_20241022`.